# Worked example: trusting one Console organization in Claude Code cloud sessions

Priya is an Owner on a Team plan. Her developers run a test script inside Anthropic-hosted Claude Code cloud sessions with **Limited** network access, and it sends Messages requests with the company's Claude Console API key. Such sessions treat a Console key as another organization's credential and, starting the week of December 14, 2026, block some of its calls. Earlier, someone had turned on **Allow API keys and sign-ins from any organization**, and Priya wants to narrow access to one organization.

At **Organization settings > Capabilities** she finds the **Trusted organizations for sandboxes** list. This list permits keys from only the organizations named in it. It applies to Cowork cloud sessions, Claude Tag, and code execution in Claude chats as well. Because malicious code in a sandbox could send data to any listed organization, she adds only the company's own.

1. At 10:00 she adds the Console organization to the list.
2. She turns off **Allow API keys and sign-ins from any organization**. A change to this setting takes about 15 minutes, whether it is turned off or on.
3. At 10:05 a developer resumes an older session. Since it resumed inside the waiting period, it can keep using keys from unlisted organizations until it stops.
4. At 10:20 another developer starts a new session, which applies the list.

One job still fails in the new session: a step that sends scheduled task triggers. Those triggers stay blocked even for listed organizations, so the team sends them from outside the session.